**Is there a flag to run several browser toolset calls in parallel? I was hoping `run_tools_eagerly` did that.**

No such flag exists. Calls on a single toolset execute one at a time, and you can't disable that behavior. It holds for both the browser toolset and the computer toolset, in beta in Claude's Python and TypeScript SDKs.

The tool runner option `run_tools_eagerly=True` (`runToolsEagerly: true` in TypeScript) addresses something else. It lets a call begin before Claude's response has finished. It doesn't lift the one-at-a-time rule, so if a turn contains three calls to your browser toolset, they still run singly.